`name` and `description` are two fields where careful writing improves a Claude API tool definition. The name should be specific: `get_current_weather` is better than `weather`. The description should be detailed, because Claude relies on it heavily to understand when and how to use the tool. This definition applies both:

```json
{
  "name": "get_current_weather",
  "description": "Get current weather for a location. Call this when the user asks about conditions right now. Pass the city and state.",
  "input_schema": {
    "type": "object",
    "properties": {
      "location": {"type": "string", "description": "City and state, e.g., San Francisco, CA"}
    },
    "required": ["location"]
  }
}
```